**Fetching a public GEO/SRA study before an nf-core run**

Reanalyzing a public dataset means getting the data before anything else; a user who already has FASTQ files locally can skip this entirely. Three commands cover it, with `<GSE>` standing for the study's accession: one reports study info, one downloads interactively into `./fastq`, and one generates `samplesheet.csv`.

```bash
# 1. Get study info
python scripts/sra_geo_fetch.py info <GSE>

# 2. Download (interactive mode)
python scripts/sra_geo_fetch.py download <GSE> -o ./fastq -i

# 3. Generate samplesheet
python scripts/sra_geo_fetch.py samplesheet <GSE> --fastq-dir ./fastq -o samplesheet.csv
```

These commands make up Step 0 of `nextflow-development`, the nf-core pipeline skill in Anthropic's Bio-Research plugin.